Some rows in a brewery group's security log show a blank "performed by" column. They come from Anthropic records in which no person acted, and the developer has been typing "unknown" into the gap.

In Compliance API Security posture activities, the `actor` object has a `type`. When that type is `system_actor`, the field `actor.service` is the one to carry over. The mapping to OCSF 1.6.0 (the Open Cybersecurity Schema Framework, an open schema for security events) places it in `actor.app_name`. This rule applies to `system_actor` only.

```python
actor = activity["actor"]
if actor["type"] == "system_actor" and actor.get("service") is not None:
    event["actor"] = {"app_name": actor["service"]}
```

The Python check also omits the attribute when `service` is absent or `null`. One version caveat applies: OCSF 1.9.0 deprecates `actor.app_name` in favor of `actor.application`, so check the attribute when validating against that version.